A mechanic is certain that a harsh review came from someone who never brought in a car. He asks Claude, "This will get taken down if I report it, right?"

When Claude works under the review-reputation skill in Anthropic's Small Business plugin, it is instructed not to make that promise. The skill says: "Never tell the owner a review will be removed; the platform decides."

Instead, the skill has Claude explain three things to the owner. The first is what the review platform's bar for removal actually is. The second is that most removal requests are declined. The third is that a calm public reply usually does more good than a removal fight. A review with no actual transaction behind it is among the cases the skill considers worth reporting, so the mechanic can request removal, but the outcome rests with the platform.